# Recipe: Re-rendering Access Transparency Timestamps in Go

Keep the served timestamp text whenever you can. A leaf entry in the Access Transparency transparency log (beta) takes every string value, including `created_at`, `accessed_at`, and `reason_code`, byte for byte as the Activity Feed served it. When your pipeline has already parsed a timestamp into `time.Time`, you have to reproduce the served rendering exactly.

Both fields are RFC 3339 in UTC with a `Z` suffix, but their precision rules differ:

- `created_at` shows no fraction when its microseconds are zero, and exactly six digits otherwise.
- `accessed_at` shows zero, three, six, or nine digits, using the shortest form that keeps its nanoseconds exact.

```go
func createdAt(t time.Time) string {
	t = t.UTC()
	if t.Nanosecond()/1000 == 0 {
		return t.Format("2006-01-02T15:04:05Z")
	}
	return t.Format("2006-01-02T15:04:05.000000Z")
}

func accessedAt(t time.Time) string {
	t = t.UTC()
	switch ns := t.Nanosecond(); {
	case ns == 0:
		return t.Format("2006-01-02T15:04:05Z")
	case ns%1000000 == 0:
		return t.Format("2006-01-02T15:04:05.000Z")
	case ns%1000 == 0:
		return t.Format("2006-01-02T15:04:05.000000Z")
	default:
		return t.Format("2006-01-02T15:04:05.000000000Z")
	}
}
```

Half a second past 18:39:58 therefore ends in `.500000Z` as `created_at` and `.500Z` as `accessed_at`.

Exactness matters because the text is hashed. The strings go into RFC 8785 canonical JSON, which has sorted keys, no insignificant whitespace, and minimal string escaping. A leaf contains no numbers, so an integer epoch value cannot stand in for a timestamp. Served fields outside the leaf version's set, such as `workspace_uuid` and `transparency_log_leaf_index`, stay out. One schema-version byte goes in front of the JSON's UTF-8 bytes to form the entry, and the leaf hash is `SHA-256(0x00 || entry)`, following RFC 6962. An extra trailing zero changes those bytes and yields a different hash.